A client on Model Context Protocol (MCP) revision `2026-07-28` has two ways to find out which versions a server speaks. It can send the RPC it wants straight away and deal with an `UnsupportedProtocolVersionError` should its preferred version turn out to be unsupported. It can also ask first, ahead of all other requests, through a method that is optional for clients to call but mandatory (MUST) for servers to implement: `server/discover`.